Shoppers on a furniture marketplace read product blurbs that Claude wrote overnight from catalog data. There is no chat box or instruction field; outsiders only see finished text. The marketplace's developer wonders whether the usual paperwork for offering zero data retention (ZDR) still applies.

Claude Platform treats this case separately. End users are the people outside the company who use its product or service. When they can't direct or prompt the model, the company classifies each offering in its product. If the Anthropic account team confirms that the company has only non-promptable offerings, the Platform Zero Data Retention terms aren't needed for those offerings. The exemption depends on that confirmation.

The developer should also raise three questions with the account team: how the ZDR eligibility check applies, how to separate traffic, and how many user profiles the company needs.